Consider an agent in Claude Managed Agents (beta) that declares no MCP server itself but can delegate to a second agent that does. Starting a session for it in a `limited` networking environment still fails with a 400 error when that server's host is absent from `allowed_hosts`. The failure is the same one seen when the first agent declares the unlisted server directly. It occurs while the environment's `allow_mcp_servers` field is `false`. Adding the server's host to `allowed_hosts` clears the error, and so does changing `allow_mcp_servers` to `true`.